**Compliance API, Code Artifact version download: which query params? Any tar option?**

There is one query parameter and no tar option. The Download Code Artifact Version Content endpoint accepts `multi_file_format`, an optional string, and `zip` is the only value it has. With it, the request path looks like this:

```
GET /v1/compliance/apps/code/artifacts/{artifact_id}/versions/{version_id}?multi_file_format=zip
```

You can leave it off entirely. It matters when a version can't be returned as a single file, for example because it has more than one file. Such a request fails with a `422` whose `error.details.error_code` is `multi_file_unavailable`, and you add `multi_file_format=zip` when the error's message says to. Versions of Claude Docs and Claude Sheets are never returned as a ZIP.